**Q: We're on standard rate limits for the Claude API. I've always seen auto-reload as a pure convenience, so I planned to set it very high and forget it. Any downside?**

Yes, because auto-reload also has a protective role. With this feature you set a threshold at which the card on file is charged automatically to replenish your usage credits. Claude API organizations with standard rate limits are advised to turn it on and configure it on the Billing page of the Claude Console, at platform.claude.com/settings/billing.

Choose the auto-reload limits with care. They keep your service running without interruption, and they also act as a safeguard against unexpectedly high usage from a leaked API key or a mistake in your code.